**Question:** A host running our Claude Enterprise MCP tunnel stack was breached, and we archived the tunnel. Its page said "Use connect tokens for this tunnel." Another tunnel is on a release older than 3.0.0. Should I start revoking certificates I don't recognize?

**Answer:** Hold off on that. With a cluster or host possibly exposed and a tunnel page that showed "Use connect tokens for this tunnel" or a **Beta token**, each tunnel has to be checked before you continue. For a tunnel on a release before 3.0.0, ask your Anthropic account team for the check, and revoke no certificate until then.

The same check of each tunnel is required if an Owner's account could also be compromised; secure that account first.